**`CLAUDE_CODE_OTEL_DIAG_STDERR`**

`CLAUDE_CODE_OTEL_DIAG_STDERR=1` makes OpenTelemetry exporter errors visible to an application that uses the Claude Agent SDK. Set it alongside the exporter variables. You then read the errors through the SDK's `stderr` callback in Python or its `stderr` option in TypeScript. Without it, the default is that the application sees no error when the endpoint is unreachable or rejects data.

```python
OTEL_ENV = {
    "CLAUDE_CODE_ENABLE_TELEMETRY": "1",
    "OTEL_METRICS_EXPORTER": "otlp",
    "CLAUDE_CODE_OTEL_DIAG_STDERR": "1",
}
```